**Skills included in the Notion plugin for Claude Code**

The Notion plugin for Claude Code comes with four specialized skills, all drawn from the Notion Cookbook. They are named Knowledge Capture, Meeting Intelligence, Research Documentation, and Spec to Implementation. The plugin packages Notion Skills alongside the Notion MCP server, so these four arrive together with access to the team's Notion workspace.